# A conversation about response time on Claude Opus 5.5

Two engineers are looking at a coding assistant built on Claude Opus 5.5.

**Priya:** Users say answers take a while. Could we disable thinking for small questions?

**Tomas:** Not on this model. Claude Opus 5.5 has adaptive thinking permanently on, and there is no setting that turns it off.

**Priya:** What does "adaptive" mean in practice?

**Tomas:** The model decides for itself how much to think. Our control over the depth is the effort parameter.

**Priya:** Our older service capped thinking with `budget_tokens`.

**Tomas:** That was extended thinking, the manual mode on earlier Claude models. Claude Opus 5.5 uses the adaptive approach.

**Priya:** Would a newer model let us opt out?

**Tomas:** Claude Opus 5.6, Claude Sonnet 5.6 and Claude Fable 5.2 are all always on as well. Claude Haiku 5.5 is listed as just "Adaptive", without the always-on note, so we would need to read up on how it behaves before assuming anything.

**Priya:** Suppose we like the thinking depth and only want the text sooner.

**Tomas:** Then fast mode is the feature to look at. It delivers faster output from Claude Opus 5.5, and we would pay a premium price for it.

**Priya:** One more complaint: someone asked for a generated file of about 180K tokens in a single reply.

**Tomas:** Our chat uses the synchronous Messages API, where Claude Opus 5.5 tops out at 128K output tokens. The higher limit, 300K, is a beta on the Message Batches API and needs the `output-300k-2026-03-24` header. A request that size belongs in a batch job, or we split it into several replies.